**Q: What work does Anthropic's legal plugin automate?**

A: The Legal Productivity Plugin, from the GitHub repository anthropics/knowledge-work-plugins, automates five kinds of work for in-house legal teams:

- contract review
- NDA triage, meaning the pre-screening of incoming non-disclosure agreements
- compliance workflows
- legal briefings
- templated responses

All five are configurable to an organization's specific playbook and risk tolerances. The playbook is the team's own record of its standard negotiating positions and terms, which it writes in a local settings file named `legal.local.md`. The plugin does not provide legal advice, and licensed attorneys should review its AI-generated analysis before anyone relies on it for legal decisions.